No network call was made, yet the client in your Claude Managed Agents sandbox says its API key is invalid. That sequence identifies the cause. A vaulted `environment_variable` secret is never placed in the sandbox: code there sees an opaque placeholder, and the actual key goes in only when a request passes through egress. A client that tests the key's shape first, for example by looking for an `sk-` prefix, is testing the placeholder. The rejection comes from the client's local format validation.